Libraries is an admin permission area in Claude Enterprise custom roles, offered at both View and Manage for members whose role is set to "Custom." View gives a read-only look at organization plugins and skills, marketplaces, publish requests, and connectors. Manage lets the member add, edit, and remove organization-shared skills, plugins, and connectors. The Manage level also includes directory management, which covers submitting and managing directory listings.